**Remote Control used to switch itself on for our team. Now Claude Code asks first, and on one laptop it's off entirely. What happened?**

Two changes in Claude Code 2.1.339 (December 7, 2026) are involved. First, Remote Control began asking in the terminal before turning on by default. As an admin, you can still enable it by setting `remoteControlAtStartup` through MDM or in `managed-settings.json`.

Second, that release changed how the `disableRemoteControl` setting is read, which may explain the laptop. Look through that machine's settings files for this entry:

```json
"disableRemoteControl": true
```

Deleting it from the settings files brings Remote Control back where it has gone off.